`sandbox_egress_restricted` is an error code that the Set Workspace Rate Limits endpoint of the Claude API (beta organization API) can return. It comes with HTTP status 403, and it appears as the value of `error.details.error_code` in the response body. The endpoint can also return the general HTTP errors that any method of the API may produce.